# Review notes: a runner change for a network with a re-signing proxy

**Context.** The change updates a runner in a Claude Code self-hosted environment (public beta, Team and Enterprise plans). The runner is on Claude Code v2.1.287 and uses Anthropic-managed git, so clones and pushes go through Anthropic. The author proposes to set `GIT_SSL_NO_VERIFY` in the runner's environment to get past a TLS-inspecting proxy, and to add the GitHub CLI to the image.

**Comment 1: the variable won't fix the clone.** The runner's own clone through Anthropic-managed git checks certificates whether or not `GIT_SSL_NO_VERIFY` is set, so it will still fail behind this proxy. Git has to trust the proxy's CA, through the host's system certificate store or through this setting:

```bash
GIT_SSL_CAINFO=/etc/ssl/corp-ca.pem
```

**Comment 2: the variable does disable checks elsewhere.** The runner removes it for its own clone and fetches. Git inside the session and any `command` hook get `http.sslVerify=false` in its place, so other hosts go unchecked, and only Anthropic-managed git stays verified through `http.<url>.sslVerify=true` entries. The `checkout` and `post-session` hooks receive the same configuration when the session has a repository on Anthropic-managed git. Please drop the variable.

**Comment 3: installing `gh` removes the built-in one.** Once `gh` is on the `PATH` that Claude Code starts with, sessions use it and lose the built-in `gh`, which offers `gh api` with a credential supplied on Anthropic's side. If the built-in version is enough, keep the GitHub CLI out of the image.

**Comment 4: if the CLI stays, two pieces are missing.** The wrapper script should mint a short-lived, least-scoped `GH_TOKEN` per session for the person who created the session. Egress must also allow `api.github.com`, since that `gh` talks to GitHub outside Anthropic-managed git, with all the access the token grants.